`latency_budget_seconds` is a keyword argument of `run_team` in the Claude Cookbook's Python notebook on multi-agent teams under latency pressure and budgets. Setting it changes only the clock line, the short elapsed-time note appended to each agent's newest user message before every Messages API call. The line gains a second number, so `[elapsed 252s]` becomes `[elapsed 252s / 600s]`. No prompt text accompanies it, and agents learn nothing else about the budget. It cannot be combined with `latency_pressure=True`.

```python
await run_team(question, latency_budget_seconds=600)
```